**Checklist for a default workspace change**

*Need the exact order. Linked billing app, new workspace.*

For Linked billing (beta), the default workspace is where customer-token requests run. Move it in this order:

1. Make the operator service account, the account that bills your customers, a member of the new workspace.
2. On the app's **Client authentication** tab, click **Change workspace**, select it, and click **Save**.
3. Wait a few minutes.
4. Refresh OAuth tokens for every customer who has a refresh token.
5. Have customers without one approve again with the same scope.
6. Archive the earlier workspace if you don't need it.

Step 3 isn't padding. Until the change reaches `auth.claude.com`, a refresh can return tokens that still run in the earlier workspace. Archiving before step 6 revokes that workspace's customer tokens.